**Enable Claude Tag switch and group DMs**

The **Enable Claude Tag** switch, which turns Claude on or off in Slack, covers group DMs. While the switch that covers a workspace is off, Claude doesn't answer in that workspace's group DMs. A group DM also can't serve as a chosen channel when an admin limits Claude Tag to specific channels. One-to-one DMs from members with a connected Claude account work differently, since the per-scope switches don't cover them.